**`anthropic-version` and `anthropic-beta` on List Events**

`anthropic-version: 2026-10-21` and `anthropic-beta: managed-agents-2026-04-01` are the two headers that the documented List Events requests share across platforms. List Events is the Claude Managed Agents beta endpoint that returns a session's events. Both headers appear with identical values on the Claude API, on Claude Platform on AWS, and on Google Cloud (Anthropic managed):

```bash
-H 'anthropic-version: 2026-10-21' \
-H 'anthropic-beta: managed-agents-2026-04-01'
```

The three platforms differ in base URL, in authentication, and in how the workspace is identified.